`max_tokens=16000` is the output limit on every Messages API request in the Claude Cookbook notebook "Multi-agent teams under latency pressure and budgets". The notebook's Python agent loop uses non-streaming `client.messages.create` calls, and the SDK rejects large non-streaming requests, so the value is kept at 16000. An agent that needs a higher output limit has to use streaming instead.

```python
max_tokens=16000,  # the SDK rejects large non-streaming requests; stream for more
```